"Study Participation Data" is Anthropic's collective term for what it gathers from a session of Anthropic Interviewer, the research survey tool on consumer products such as Claude Free, Pro, and Max. For sessions completed on or after September 29, 2026, the term covers the responses given during the interview, any associated survey or study metadata, associated account data, and metadata about participation such as timestamps and session identifiers. Anthropic's Privacy Policy gives more detail on how this data is handled.